A market size waterfall, a competitive positioning matrix and a valuation scatter plot are the examples given when one Anthropic skill calls charts essential. Its finished report comes as PowerPoint or Word, holding market overview and sizing, a valuation summary, a table comparing companies, a map of the competitive landscape, and charts of valuation history, share trends and market growth. Detailed company data goes into an Excel appendix. The skill is sector-overview, from the market-researcher plugin in the anthropics/financial-services GitHub repository.